So that its outputs use the words a plant already uses, Claude for Manufacturing records that plant's terms during setup. Two kinds of term are collected: what the plant calls each join key, and what it calls each organizational unit. The exercise is brief, yet it affects every report that follows. This vocabulary mapping is Step 5 of the plugin's `onboarding` skill, coming after the time interview.